**I built an MCP server and it works fine in Claude Code. Does it have to live on my laptop forever?**

No. An MCP server has two places it can run: locally or at a public URL. When it runs locally, Claude Code launches it on your own computer, which makes you its only user. When it sits at a public URL, it becomes reachable from other computers, and both Claude Code and the Claude app can connect to it there. Picture a meeting-room booking server that a company's developers run locally: only the developers use it, in Claude Code. Once it is hosted at an address like `https://rooms.example.com/mcp`, the rest of the staff can use it from the Claude app too.